**A direct agreement is required, but it isn't enough for ZDR**

Having a direct agreement with a customer does not by itself let you give that customer zero data retention (ZDR) on the Claude models that the rule covers. Anthropic also expects the customer either to be named on its eligibility list or to satisfy criteria it has approved in writing. The reverse holds as well: a listed company with no direct agreement with you doesn't qualify. Customers who clear both hurdles are eligible end customers, and nobody else may be started on ZDR through your Claude Platform product.